Variance drivers, in Claude for Manufacturing's quote-build skill, are the named reasons two hours figures for the same operation disagree. Every variance flagged for exceeding the threshold has to list them. The skill's examples of what can differ are a tool-change allowance, a feed taken at nominal diameter, a finish pass present in one figure and absent from the other, a revision change, and a backflushed standard, meaning a routing standard posted under a work order number as though it were actual hours.